**`bedrock:ApplyGuardrail` and the Claude apps gateway**

`bedrock:ApplyGuardrail` is the AWS permission to grant when a Bedrock upstream in the Claude apps gateway's `gateway.yaml` has a `guardrail` block, which applies an Amazon Bedrock guardrail to its inference requests (Claude Code v2.1.281 or later on the gateway server). Grant it on the guardrail, to the principal that signs that upstream's requests. That principal is the gateway's AWS principal, unless the upstream uses `assume_role`, in which case it is the role named in `role_arn`.